Two repositories make up Ngozi's platform, and each has its own written conventions. She wants to know whether Claude will have both sets when it begins a task, including a rule that she scoped to one directory of database migrations.

In Claude Code Projects (public beta), each task runs in a thread, and a cloud thread loads these from the root of every project repository when it starts:

- `CLAUDE.md`
- `.claude/CLAUDE.md`
- `.claude/rules/`

Both of Ngozi's repositories contribute their instructions, provided that both are added to the project. The exception is path-specific rules, those tied to particular paths, which do not load at the start. Her migrations rule is of that kind, so she should not count on it being loaded when the thread begins.